`bundle_on_call` is a status `400` Bundle error in the Claude Tag API (beta, Claude Enterprise organizations only). Its message is:

```text
bundle_id: the on-call bundle is edited in claude.ai
```

The Bundle in the request belongs to the organization's on-call setup. For such a Bundle, the API refuses a change request even when it would change nothing. Make the change in claude.ai.